**I've heard Lazy AI cut down on code that needs repeated fixing by about half once it started using Claude. Is that right?**

Yes, roughly half is accurate. Anthropic's case study on Lazy AI, a platform that builds web apps from conversational prompts, reports a 51% reduction in code generation that requires multiple rounds of fixes. The model Lazy AI had integrated for coding tasks was Claude 3.5 Sonnet. The 51% figure concerns generated code that needed several rounds of fixes, and the case study credits the drop with streamlining development workflows and improving efficiency on Lazy AI's platform.